**I expected a flat log in the Claude Managed Agents Console, but the transcript looks chunked. What's the grouping, and can I get it out as a file?**

The session viewer groups the transcript by model request. Within that grouping you see thinking, tool calls with their inputs and results, and streaming text.

To take it elsewhere, use copy or download-as-JSON. Check the **Filter events** box first: when a filter is active, the export is filtered as well. That is convenient when you want only the events for one tool, but clear the filter if you want an unfiltered export. The viewer is under **Managed Agents** -> **Sessions** in the Console sidebar, for Developers and Admins.